**What moves agents from pilot to production**

Governance, permissions, transparency, and reliability decide whether AI agents get past pilot programs and reach production, according to one of five lessons that Anthropic published on August 20, 2026. The same lesson ties product-market fit to how confident users are and how prepared they are to admit agents into real work. The claim belongs to monday.com's team, which summarizes it as "Adoption depends on trust as much as it does on capability."